**Grayed-out "Enable" button under HIPAA Compliance**

The "Enable" button under HIPAA Compliance in Claude's Organization settings > Data and privacy can appear grayed out, because some Enterprise organizations can't enable HIPAA from organization settings. A Primary Owner who sees this should hover over the button to learn what to do next. If the message says to contact Anthropic Support, the Primary Owner reaches out to request HIPAA. HIPAA isn't enabled until a checkmark appears in the HIPAA Compliance section.